The SDK thread helper, `client.beta.messages.thread` in Anthropic's Python and TypeScript SDKs, is the preferred way to use message threads, the beta Claude Messages API feature that keeps a conversation on the server for a short time. It handles the work that comes with sending the `thread` field by hand. The helper adds the beta header, creates the thread on the first turn, leaves `system` and `tools` out of continue requests, and keeps the full conversation in memory.